**Handling Managed Agents custom tool calls without writing the execution loop**

A client that executes custom tools for a Claude Managed Agents session has several jobs beyond running the tool: passing over calls that were denied or have closed, answering calls from subagents, reconnecting, and retrying its sends. Developers working in Python, TypeScript or Go can hand these jobs to their SDK. The component that takes them on is the session tool runner.